The `paidsync` skill is the start-here guide among the eleven skills of the PaidSync plugin in the Claude marketplace. It is the starting point for any question about the user's own paid ads or ad accounts. The platforms that it covers include Google Ads, Meta (Facebook and Instagram), LinkedIn, TikTok, Microsoft Advertising, Snapchat, Reddit, Pinterest and X.